**Command hooks and HTTP hooks: input and output in Claude Code**

Command hooks in Claude Code are shell commands that run at lifecycle events. Each one receives JSON data about the event on stdin and reports its result through exit codes, stdout, and stderr. HTTP hooks are endpoints that Claude Code calls instead. They get the same JSON as the body of a POST request, and they communicate their result through the HTTP response body.